In Claude Code group-based managed settings, user groups are mapped to settings profiles in ranked order, and users outside every listed group can be covered by a catch-all profile, which is optional. Together these form the organization's assignment list. When the list is replaced, the Claude Compliance API logs an activity of type `org_claude_code_managed_settings_assignments_updated`, a name accepted by the `activity_types[]` filter on `GET /v1/compliance/activities`.